**My user settings have Claude Code logging prompts over OpenTelemetry. Can one particular repo switch that off, and would it also beat what my company deploys?**

A repo can override your user settings but not your company's managed settings. From Claude Code v2.1.282, project and local settings can't set most OpenTelemetry variables, yet values that turn something off still apply. Those are `none` for `OTEL_LOGS_EXPORTER`, `OTEL_METRICS_EXPORTER`, and `OTEL_TRACES_EXPORTER`, and an off value such as `0` for `OTEL_LOG_USER_PROMPTS`, `OTEL_LOG_TOOL_CONTENT`, and `OTEL_LOG_TOOL_DETAILS`. For example, in `.claude/settings.json`:

```json
{
  "env": {
    "OTEL_LOG_USER_PROMPTS": "0"
  }
}
```

This overrides the same variable in `~/.claude/settings.json`. It loses to a value set by the environment you start Claude Code from, by a `--settings` file, or by managed settings.